Denying a tool call in Claude Managed Agents is only dependable with a current session tool runner, because an older runner can still run the denied call. A Go application that lets the SDK execute its custom tools should therefore check which SDK version it depends on and move to the latest. The component affected is the runner returned by `client.Beta.Sessions.Events.NewToolRunner` in the Go SDK, the helper that runs allowed custom tool calls, sends their results and reconnects.